**A pull request that adds the token endpoint as an audience**

Reviewing a configuration change for a pet insurance claims assistant, an engineer sees that a teammate added the login service's token endpoint to `agent_identity.direct.audiences`, reasoning that agents talk to it and so it must be an audience. The change is meant to enable workload authorization grants (beta) on self-hosted Claude Managed Agents, where the server signs a grant, a short-lived JWT identifying the agent, and trades it for an OAuth access token.

The reviewer should reject that line. Each authorization server's token endpoint stays out of `agent_identity.direct.audiences`, because an MCP server could offer an agent token there as a grant. The right places are elsewhere in the settings file: the token endpoint's host and port go under `mcp.allowed_hostnames`, and the authorization server is listed under `agent_identity.wag.authorization_servers`.